**For latency reasons I can't turn thinking back on. Am I stuck with Claude Sonnet 5 rarely calling my inventory lookup tool?**

You're not stuck, because the prompt is a lever too. With `thinking: {type: "disabled"}`, Claude Sonnet 5 is less likely to reach for tools, so an application that depends on tool calls in that mode should carry an explicit nudge in its system prompt. For example:

```text
Stock levels change constantly. Call the inventory lookup tool before answering any question about availability.
```

The technique also applies with thinking on. Whenever you want more tool use, tell Claude Sonnet 5 when to use its tools and how to use them properly. If web search tools sit idle, for instance, describe clearly why the model should search and how.